**Reading a supplier's invoice without saving it by hand**

Marta handles purchasing at a furniture maker. Her company runs Claude Desktop on third-party inference, meaning conversations go to the company's own inference provider. Every week she downloads 3 MB invoices from Gmail herself before she can ask Claude about them.

She can skip that step. When her administrator has configured a `managedMcpServers` entry for Google's Gmail server, which is one of Google's remote MCP servers, Claude can open an email's attachments and save them. The size limit is 12 MB per attachment, so her invoices fit, while a 20 MB catalog file would not. Her app must be Claude Desktop 19.56994.0 or later. The administrator also needs to enable the Gmail API in the Google Cloud project and allow devices outbound HTTPS access to `gmail.googleapis.com` and `gmailmcp.googleapis.com`.